"Sources of truth" is a layer of Anthropic's agentic self-service analytics stack, described by its data team in a June 3, 2026 article. Where data foundations are the warehouse itself, sources of truth are the reference surfaces the agent consults to navigate it. They turn a stakeholder's phrase such as "weekly active users" into a specific, governed entity in the data model. The team lists four, roughly in descending order of trust: the semantic layer, lineage and the transformation graph, the query corpus, and business context.